Naming a household exactly as it appears in CAIS's records does not guarantee a direct answer about its alternative investments. The response may contain no figures at all, only a list of households with matching names and a question about which of them is meant. This behavior belongs to CAISey, CAIS's assistant, and the Claude for Financial Advisors plugin from Anthropic notes in its `ask-caisey.md` file that it has happened even with an exact name.